**Permission changes in the Claude GitHub App**

The Claude GitHub App, used by the Claude Code GitHub Action and other Claude features on GitHub, can change its permission set before the features that need the new access arrive. Whenever it requests a permission it didn't hold before, GitHub prompts the account owner for approval, or an organization owner if the app is installed for an organization. Until that approval is given, the installation stays on its old permissions. One example is Actions access moving from read to write, which lets the app re-run workflows instead of only viewing runs and logs.